**How a long-running AKS pod keeps supplying Entra tokens**

A pod on AKS (Azure Kubernetes Service) that calls the Claude API for hours goes through many refreshes of its Anthropic access token. In SDKs whose identity token option accepts a provider, each refresh triggers another call to that provider. In Python, a function such as `fetch_entra_token_via_federation` rereads the `AZURE_FEDERATED_TOKEN_FILE` file and asks Microsoft Entra for a token whenever it runs, so it is handed over by name: `identity_token_provider=fetch_entra_token_via_federation`. Counterparts are `.identity_token()` in Rust, `IdentityTokenConfig` in Java, `option.WithFederationTokenProvider()` in Go, `IdentityTokenProvider` in C#, `identityProvider` in PHP and `identityTokenProvider` in TypeScript.